# Worked example: a support ticket schema for Claude structured outputs

A developer wants Claude to turn a customer email into a ticket record through structured outputs on the Claude API, the feature that constrains output to a JSON Schema. The schema below uses only supported features. Some rules differ on Claude 5.5 and earlier models.

```json
{
  "type": "object",
  "properties": {
    "record_type": { "const": "ticket" },
    "priority": { "type": "string", "enum": ["low", "normal", "high"] },
    "sender": { "type": "string", "format": "email" },
    "received": { "type": "string", "format": "date-time" },
    "order_ref": { "type": "string", "pattern": "^ORD-\\d{4,8}$" },
    "escalate": { "type": "boolean", "default": false }
  },
  "required": ["record_type", "priority", "sender", "received", "order_ref", "escalate"],
  "additionalProperties": false
}
```

**Types.** Object, array, string, integer, number, boolean and null are all available, and `default` is supported on every one of them. An object's `additionalProperties` has to be `false`, since any other value produces a 400 error.

**Fixed values.** The output matches `const` and `enum` exactly, so `priority` comes back as one of the three listed strings. Both keywords take strings, numbers, booleans or nulls only. A complex type inside an enum is rejected with a 400 error.

**Formats.** The schema uses `email` and `date-time`. The other eight supported string formats are `time`, `date`, `duration`, `hostname`, `uri`, `ipv4`, `ipv6` and `uuid`.

**Pattern.** The `order_ref` regex combines full matching (`^...$`), the `\d` class and a simple `{n,m}` quantifier. Partial matching is supported as well, along with `*`, `+`, `?`, groups written `(...)`, and the classes `[]`, `.`, `\w` and `\s`.